# The life of one cache entry, from write to deletion

A prompt cache entry in the Claude Messages API passes through four stages. This timeline follows an entry for a long system prompt that uses the default lifetime.

**Creation.** The entry is written at the content block that carries `cache_control`, and nowhere else. That block should be the last one that stays identical from request to request, and one such breakpoint at the end of the static content is enough in most cases. A marker on a timestamp or on the incoming user message would instead create a new entry each time without ever producing a hit. The write is billed at 25 percent above the base input token price for the 5-minute TTL (lifetime), or at 2x the base price for the 1-hour TTL.

**Residence.** The KV (key-value) cache representation and the cryptographic hash of the cached content sit in memory only. Neither is stored at rest.

**Reuse.** Every request that reads the entry pays a fraction of the base input price, at a multiplier that differs by model, and restarts the lifetime. Timing runs from the start of the request. If a request begins at 10:00 and generates until 10:03, a follow-up has about two minutes of the 5-minute minimum left. Workloads with long responses that might miss the window should use the 1-hour TTL.

**Expiry.** An application has no way to clear the cache by hand. A prefix expires automatically after a minimum of 5 minutes of inactivity. Once the minimum lifetime has passed, 5 minutes for standard entries or 1 hour for extended ones, deletion is prompt but not immediate.